**Q: I'm a quality manager and I check numbers. Is it true that even a line like "no prior NCR" has to be backed up in a root-cause-capa report?**

Yes. The root-cause-capa skill in Claude for Manufacturing requires a figures block as part of its evidence appendix, following `shared/computed-figures.md`. The block lists every limit, mean, ratio, count and cluster share stated anywhere in the output, each with the computation it came from. Claims of absence are covered too: a statement that there was no prior NCR (nonconformance report), or no maintenance event in the window, must carry the query that returned nothing.

The block is for internal use. It stays on the internal side of the redaction diff, the reviewable record of what is removed for the customer-facing pack.